**Debugging checklist for the Zoom MCP Server**

The debugging checklist at the end of the partner-built Zoom plugin's MCP error reference has four steps. First, confirm that the client can discover the current MCP tool list through `tools/list`. Second, confirm that the bearer token is fresh. Third, verify the exact MCP-specific scopes, not just adjacent REST scopes. Fourth, re-discover the target meeting or recording instead of reusing guessed IDs.